**Refactoring example: three near-identical agents become one (Claude Managed Agents, TypeScript SDK)**

A script created a separate agent for each of three jobs: daily assistance, a repeatable regression run and an occasional job with a different prompt. All three agents had the same toolset. Since an agent in Managed Agents is reusable and versioned, one definition can serve every job.

The shared agent receives its `name`, `model`, `system` prompt and `tools` once. It uses the agent toolset with both web tools disabled:

```ts
const agent = await client.beta.agents.create({
  name: "Coding Assistant",
  model: "claude-opus-5-6",
  system: "You are a helpful coding agent.",
  tools: [{
    type: "agent_toolset_20260401",
    default_config: { permission_policy: { type: "auto" } },
    configs: [
      { name: "web_fetch", enabled: false },
      { name: "web_search", enabled: false },
    ],
  }],
});
```

A session means nothing without an agent, so each job calls `client.beta.sessions.create()` with a reference to this one. Only the form of the `agent` field differs:

```ts
const daily = agent.id;
const regression = { type: "agent", id: agent.id, version: agent.version };
const occasional = {
  type: "agent_with_overrides",
  id: agent.id,
  system: "You explain code to beginners.",
};
```

Each value is passed as `agent`, alongside the required `environment_id`. The plain string in `daily` resolves to the latest version. The object in `regression` fixes one version. The object in `occasional` replaces the system prompt for that session alone, leaving other sessions unaffected.

Besides `system`, the override form can replace `model`, `tools`, `mcp_servers` and `skills`, five settings in total. Its `version` key is optional and is left out here.